**arXiv support in the `view-pdf` skill**

The `view-pdf` skill of the PDF Viewer plugin, published in the GitHub repository anthropics/knowledge-work-plugins, names arXiv as a supported source. URLs of the arXiv `/abs/` form auto-convert to the PDF, so Claude can pass one as the `url` parameter of `display_pdf`, the tool that opens a document in the interactive viewer. The automatic conversion is stated for arXiv alone. For other sites such as bioRxiv, Zenodo and OSF, the skill asks for the direct HTTPS PDF link instead of the landing page.